A recipe assistant whose system prompt has short rules followed by a large cookbook can cache that prompt on the Claude API for an hour. In the Anthropic PHP SDK the system prompt is written as an array of text blocks in `system:`, using plain arrays with camelCase keys. The final block carries the marker, `cacheControl`. Its basic value is `['type' => 'ephemeral']`, and adding `'ttl' => '1h'` sets the 1-hour time to live.

```php
system: [
    ['type' => 'text', 'text' => $rules],
    ['type' => 'text', 'text' => $cookbook, 'cacheControl' => ['type' => 'ephemeral', 'ttl' => '1h']],
],
```